**I have a long Markdown doc describing our invoice review process, plus two reference files. How does that become a skill my agent can use?**

Package it as a custom skill. In Claude Managed Agents (beta), a custom skill is a directory that you author, containing a file named `SKILL.md` along with any supporting files, so your two reference files go in the same directory. Upload it to your workspace in either form: a zip archive or individual files.

Creating the skill returns an ID with the form `skill_*`, such as `skill_01AbCdEfGhIjKlMnOpQrStUv`. Keep that ID, because it is what you reference when attaching the skill to an agent. On Amazon Bedrock, this upload path doesn't apply; agents get skills from folders there, without the Skills API.